While building a warehouse stock agent on the Claude API, a developer estimates how much room each step of a reorder job takes. Her spreadsheet counts the question, the tool calls and the tool results, and assumes that Claude's reasoning from step one is gone by step three. She also wonders whether a different model would discard it.

Within a tool loop, thinking from earlier requests of the same assistant turn stays in the context on every model. The turn covers all requests until Claude gives its full response, including those that return tool results. Changing models does not alter this rule.

Her estimate should count those earlier thinking blocks, which carry Claude's reasoning. Her code should send each assistant message back whole, with every `thinking` and `redacted_thinking` block in its original order. Editing, reordering or dropping some blocks of a run returns a 400 error.